Is it safe to ship customer billing to production on Linked billing today? Anthropic cautions that the underlying service might not be suitable for that, because behavior, parameters, and endpoints can shift before the beta ends. The software is prerelease, and its use falls under the Service Specific Terms together with whatever agreement the developer has with Anthropic, such as the Commercial Terms of Service. The service in question is Claude Platform OAuth, classed as a Beta Service.